**Q: I found a Helm chart called cma-sandboxes in Anthropic's CLI repo. What is it for, and how much does one install cover?**

The cma-sandboxes chart lives in the anthropics/anthropic-cli repository under `sandboxes/kubernetes/chart`. It is the Helm chart for that repository's Kubernetes recipe, which runs sandboxes on a Kubernetes cluster.

The scope of a single release is narrow: it installs the sandboxes of one environment into one namespace. Think of a release as paired with exactly one environment and one target namespace, not as a cluster-wide install that serves several environments. The chart also expects some pieces to exist already, including the Agent Sandbox controller, nodes that run gVisor, the namespace itself and that environment's Secret, so prepare those before installing.